**WebFetch rule patterns in Claude Code**

WebFetch allow rules in Claude Code set which sites the web-page tool may fetch, and they come in these forms:

- `WebFetch(domain:example.com)` allows that one domain.
- `WebFetch(domain:*.example.com)` allows the domain's subdomains.
- `WebFetch` or `WebFetch(domain:*)` allows every site.

A `domain:` allow rule has a second effect: sandboxed Bash commands can reach that domain too. This stops applying when a setting, such as the managed `allowManagedDomainsOnly` key, makes sandboxing ignore the rule.